Anthropic's data controls API is the beta interface for configuring a Google Cloud project's storage under Enterprise Frontier Safeguards (EFS), itself in beta on Google Cloud's Agent Platform. It sets the project's Cloud Storage buckets and, optionally, Cloud KMS keys. Calls go to the Claude API and not to Agent Platform. Anthropic's approval is needed to set keys and buckets, and EFS doesn't use a bucket until the project is opted in.